**Q: I've always enabled Skills by putting `'Skill'` in `allowedTools`. A colleague says that's the old way in the TypeScript Agent SDK. What should I use?**

Your colleague is right. Version 0.2.133 of the Claude Agent SDK for TypeScript deprecated passing `'Skill'` in `allowedTools` in favor of the `skills` option.

The `skills` option arrived in version 0.2.120 and matches the Python SDK. It controls which Skills are loaded into the main session, and its type is `string[] | 'all'`. Pass an array of strings to choose particular Skills, or pass `'all'`:

```ts
skills: 'all'
```

When you migrate, remove `'Skill'` from `allowedTools` and state your choice in `skills` instead.